Planning an agent for Claude Models on Google Cloud (Google managed) means working around seven missing tool and agent features. Three are agent infrastructure: programmatic tool calling, the MCP connector, and Agent Skills. Another three are server-side tools: advisor, web fetch, and code execution. The seventh unsupported item, listed in a category of its own, is Claude Managed Agents.